Prefilling the assistant message returns a 400 error on Claude Fable 5.2 and Claude Mythos 5.2, just as it does on Claude Fable 5.1. System prompt instructions are the replacement. The sampling parameters `temperature`, `top_p`, and `top_k` also belong outside requests to these models: omit all three, as on Claude Fable 5.1, because some of their values return a 400 error.